**Self-test: tool loops on the Claude Messages API**

The setting for every question is an app that gives `claude-opus-5-6` a `get_weather` tool and asks what to pack for Lands End.

**1. Claude calls the tool once. How many requests does the answer take, and who writes the later one?**
Two. The Messages API returns one next message per conversation it receives, and your code constructs the second request from the first response.

**2. Which response field tells the app whether to continue?**
`stop_reason`. Seeing `tool_use`, the app sends another request with the result; seeing `end_turn`, it leaves the loop. Further stop reasons exist beyond this pair.

**3. The call's `id` is `toolu_01T1x1fJ34qAmk2tNTrN7Up6`. Write the message that returns the forecast.**

```json
{
  "role": "user",
  "content": [{
    "type": "tool_result",
    "tool_use_id": "toolu_01T1x1fJ34qAmk2tNTrN7Up6",
    "content": "Morning fog, then sun. High of 64°F, wind 15 mph."
  }]
}
```

Full marks require the `user` role, the `tool_result` block type and a `tool_use_id` identical to the call's `id`.

**4. Where did the final answer appear in this exchange?**
In a `text` content block, in a response whose `stop_reason` was `"end_turn"`:

```json
{ "type": "text", "text": "Bring a windbreaker, sunglasses, and water." }
```

**5. True or false: the second request is billed only for the tool result.**
False. Its input includes the tool definition, the question and the tool call as well as the result. The app's `input_tokens` were 610 on the first request and 720 on the second.